**Which sources each added-directory settings file needs**

A plugin switched on in a directory given to Claude Code through `--add-dir` can go unread because the session has the wrong setting sources active. The requirement depends on the file holding the `enabledPlugins` value of `true`. The `.claude/settings.local.json` file needs two sources together, `project` and `local`, while `.claude/settings.json` needs just `project`. A default CLI session meets both requirements, since it starts with `user`, `project`, and `local` on. Check whether the session's list was narrowed with the flag that sets these sources, `--setting-sources`.